# Per-tool settings for `glob`, `grep` and `read` in the Anthropic Terraform provider

The Anthropic Terraform provider (anthropics/terraform-provider-anthropic) is public beta software. It describes a Claude Managed Agents agent with the `anthropic_beta_agent` resource. An agent's `tools` list can contain `agent_toolset_20260401`, a toolset configured at two levels. `default_config` holds the default configuration applied to all tools in the set, and `configs` is a list of per-tool overrides.

Three of the per-tool entries, `glob`, `grep` and `read`, share an identical and very small schema. Each one accepts exactly two attributes, `enabled` and `permission_policy`, and both are optional.

The first, `enabled`, is a Boolean. It determines whether the tool is enabled and available to Claude, and a value set on an individual tool overrides the `default_config` setting.

The second, `permission_policy`, controls whether calls to that tool are auto-approved or require confirmation. It is a nested object rather than a string. For `glob`, `grep` and `read`, and likewise for `edit`, it has three optional nested attributes: `always_allow`, `always_ask` and `auto`. The schema lists no fields inside any of them, so each is written as an empty object.

```terraform
resource "anthropic_beta_agent" "example_beta_agent" {
  model = { id = "claude-opus-5-5" }
  name  = "My First Agent"
  tools = [{
    agent_toolset_20260401 = {
      configs = [
        { glob = { enabled = false } },
        { grep = { permission_policy = { always_allow = {} } } },
        { read = { enabled = true, permission_policy = { always_ask = {} } } },
      ]
    }
  }]
}
```

In this configuration `glob` is switched off and `read` is switched on, regardless of the setting in `default_config`. The `grep` entry sets only its permission policy, to `always_allow`, while `read` uses `always_ask`.